**Which arguments does /loop need in Claude Code?**

*Do I have to give `/loop` both a time and a prompt, or can I skip one?*

Both are optional for the `/loop` bundled skill, and what you supply decides how the loop behaves.

```text
/loop 5m check the deploy
/loop check the deploy
/loop
```

The first line has an interval and a prompt, so your prompt runs on a fixed schedule. The second has only a prompt, so it runs at an interval that Claude chooses on each iteration. The third has no prompt, so Claude Code runs its built-in maintenance prompt, or your `loop.md` file of default instructions if one exists. Giving an interval alone, such as `/loop 15m`, also runs the maintenance prompt or your `loop.md`.